On Monday morning an estimator at a contract machining company finds a customer's request for pricing in her queue. Normally she reads it through, digs up what comparable work cost in the past, and then writes the quote herself.

Anthropic uses this very job as its example for Claude for Manufacturing, a Claude plugin available on Team and Enterprise plans. According to Anthropic, an estimator can have Claude do three things: read the customer's request, compare costs on similar jobs, and draft the quote. The plugin drafts from the systems the company already runs, with connectors for Autodesk Fusion, Infor, Microsoft 365, and Oracle NetSuite.

The quote still passes through human hands, because the plugin's skills are built to end with a person's review before work reaches a customer or supplier.